Legacy workspace key replacement on Claude Platform is not a one-size swap. The right successor follows from where the code runs:

- A workload with an identity provider moves to Workload Identity Federation, which needs no long-lived key.
- Code you run on your own computer moves to CLI sign-in.
- Any other code moves to a personal key or a service account key.

A workspace key is the Developer API key type that acts as no one and works in the workspace it was created in.